**My agent does a big research step before it writes code, and I'd love for that step to happen somewhere separate with a clean slate. Does the Claude Agent SDK have something for that?**

Yes, subagents. They are the Claude Agent SDK feature for delegating an isolated subtask, such as research or review, to a fresh context. Two settings are involved: the `agents` parameter and `allowedTools: ["Agent"]` (the Python SDK spells the second option `allowed_tools`).

Your hooks carry over to the delegated work. Filesystem hooks from `settings.json` fire in the main agent and any subagents it spawns, and programmatic hook callbacks passed to `query()` fire inside subagents as well.